**Buttons in an `actions` element: the Zoom plugin's sample Team Chat bot**

An `actions` element is the part of a chatbot message that holds buttons in the Zoom plugin's sample Team Chat bot, found in Anthropic's knowledge-work-plugins repository. Every button has `text`, `value` and `style`. "Join Meeting" takes the value `join_${meetingData.id}` and the style `Primary`, while "Share Link" takes `share_${meetingData.id}` and the style `Default`. `meetingData` is the parsed response from creating the meeting.

```javascript
{
  type: 'actions',
  items: [
    { text: 'Join Meeting', value: `join_${meetingData.id}`, style: 'Primary' },
    { text: 'Share Link', value: `share_${meetingData.id}`, style: 'Default' }
  ]
}
```